# Questions and answers: dictation that stops in the Claude Code VS Code extension

**How long can one recording run?**
With the Claude Code panel visible and the connection and microphone working, a recording ends 10 minutes after it starts, or sooner if 60 seconds pass with no recognized words.

**Does hiding the panel matter?**
It does. Once the panel is hidden, the recording ends after 15 seconds without recognized words, or two minutes after the moment it was hidden. Keep the panel in view while you dictate.

**Which messages tell me the extension stopped the recording?**
Look for `Dictation stopped: no speech recognized for 60 seconds`, `Dictation stopped at its 10-minute limit`, or `Dictation stopped: this panel was hidden`. Before v2.1.332, the first two read `Dictation stopped: no speech recognized for 15 seconds` and `Dictation stopped at its 2-minute limit`.

**Are my words lost, or sent without me?**
Neither happens. Anything recognized so far stays in the prompt box unsent. Click the microphone button again to add more.

**I was talking the whole time, yet it stopped for 60 seconds of no speech. What now?**
Apply the fixes for `No speech detected`, the error for audio that reaches the transcription service without any words being recognized: speak closer to the microphone, lower the background noise, and check that the dictation language matches the language you are using.

**How is that different from `No audio detected from microphone`?**
That message means the recording captured silence. Make sure the intended input device is the system default and that its level is neither muted nor close to zero. The setting is under Settings → System → Sound → Input on Windows and System Settings → Sound → Input on macOS.